A sales director wants a briefing short enough to read before a client meeting, while her colleague in research insists on a single sheet. Both ask how long a generated company profile will run.

The tear-sheet skill in the S&P Global plugin (anthropics/financial-services repository) sets default page lengths by audience:

- Equity Research: 1 page, because density is the convention there.
- IB / M&A (investment banking and deal work): 1-2 pages.
- Corp Dev (corporate development): 1-2 pages.
- Sales / BD (business development): 1-2 pages.

These are defaults, and the user can override them by stating a preferred length. When content exceeds the target, the reference file for that audience, for example `references/sales-bd.md`, specifies which sections Claude should cut first.